`--ax-screen-reader` is a Claude Code command-line flag that governs screen-reader mode, the flat-text output without decorative borders or animations, for a single session. It ranks highest of the three controls for that mode. The flag takes precedence over the `CLAUDE_AX_SCREEN_READER` environment variable, and the flag and the variable each take precedence over the `axScreenReader` key in a settings file. Both overrides apply to that one session.